**Labelling a vault and the credentials inside it (Managed Agents, Ruby)**

`"Alice"` and `"Alice's Slack"` are labels for two different objects in Claude Managed Agents (beta). The shorter one belongs to a vault, which holds credentials for MCP servers. The longer one belongs to a Slack OAuth credential stored in that vault. Each credential takes a name of its own in addition to the vault's name. Ruby code sets both with a keyword spelled the same way, `display_name:`, once in `client.beta.vaults.create(display_name: "Alice", ...)` and once in `client.beta.vaults.credentials.create(vault.id, display_name: "Alice's Slack", ...)`.